Suppose an engineer tries out a Terraform configuration on a laptop and later hands the same configuration to an automated deploy job. With the Anthropic Terraform provider on the Claude API, those two runs call for different credentials. On the laptop, the engineer signs in at the terminal, and the resulting `ant auth login` profile does the work. For the unattended job, and for any other automation, the right choice is Workload Identity Federation.